`agent.tools`, when sent to `sessions.update()` on an `idle` Claude Managed Agents (beta) session, becomes the session's whole tool configuration. A trimmed array can therefore relax settings that the developer never meant to touch. Three things have to be retained: the toolset's `default_config`, the toolset's `configs`, and the `permission_policy` of every custom tool. If they are dropped, the permission policy reverts to `always_allow` and the web tools, web search and web fetch, are switched on again.